**Ocean Depths in theme-factory: teal for emphasis, seafoam for the lighter bits. Correct?**

Yes. The Ocean Depths theme in the theme-factory skill of Anthropic's `anthropics/skills` repository has two accent colors, and they divide the work as you describe. Teal, `#2d8b8b`, is the "Accent color for highlights and emphasis." Seafoam, `#a8dadc`, is the "Secondary accent for lighter elements." Something that should stand out on a slide takes Teal, while lighter elements take Seafoam. The other two palette colors are not labeled as accents: Deep Navy (`#1a2332`) is the primary background, and Cream (`#f1faee`) is for text and light backgrounds.